**When to delete invalid thinking yourself**

Three situations call for deleting thinking blocks by hand after a Claude API "bound to a different conversation" error on a model like `claude-sonnet-5-5`. In the first, you have no way to send the binding setting. In the second, a secret, personal data, or injected text was removed, and the thinking shouldn't remain in the history you store. In the third, requests use `"disabled"` or `"between_tools"`, and moving to `"adaptive"` would enable thinking and raise output tokens. The automatic alternative that suits none of these is the beta option `prefix_mismatch_behavior: "drop_block"`.